Listeners text song requests to a community radio station, and a bot on Claude Sonnet 5.5 answers after searching the music library. Some replies arrive with stray angle-bracket tags mixed into the words. The developer starts writing a filter, then rereads the system prompt:

```text
Skip all reasoning. Never think before replying.
```

The bot also sends `thinking: {"type": "between_tools"}`, the setting that runs Claude Sonnet 5.5 without up-front thinking and the lowest thinking setting the model has. That setting already does what the prompt lines were meant to do.

With `between_tools`, any instruction telling the model not to think should be removed. Such instructions make Claude Sonnet 5.5 more likely to write internal XML tags in its visible output. The fix is to delete those lines and keep `between_tools`, which is accepted at `high` effort or below and returns a 400 error at `xhigh` or `max`.